**Provider access and connectors on a new device**

If a user saved the inference provider's API key in the in-app configuration window of the old device, that key has to be typed in again on the new one. Every connector also needs reconnecting, and the app may ask for a fresh sign-in to the provider. These tasks belong to the user after an administrator moves their Claude Desktop on third-party (3P) data with a copy, the method that copies the user's data folders from the old device to the new device.